A coffee roastery's wholesale bot on Claude Fable 5.1 reads stock levels from an MCP server. Its developer, about to record traffic to trace lost reasoning, wonders which secrets the recording will pick up.

For preserved-thinking diagnosis, where the Claude API checks replayed `thinking` blocks against the earlier conversation, a capture needs two things only: the request body and the `anthropic-beta` header. `x-api-key` and `Authorization` are never recorded.

One secret sits inside the body itself. The MCP server's `authorization_token` is replayed just as the bot sent it, because the connector's tools are part of what the check compares. Editing it out isn't the remedy. The developer issues a test-scoped token for the stock server, runs the capture sessions with it, and rotates it once they are done.